**I'm writing the final `narrative.md` for an eval hill-climb and planned to open with the summary. Which headings does it need?**

Open with the final status table instead; it stays at the top of the file. The executive summary comes after the table and has four parts:

- **Recommended change**
- **Versus baseline**
- **Why trust this**
- **What else was tried**

This is the closing form of `narrative.md` in eval hill-climbing, the process of improving a Claude-powered app by repeatedly running a fixed eval, reading the failures and changing the codebase. Rewrite the file into this shape once the loop has ended and the codebase sits at the version that won on test. After the rewrite, regenerate `report.html` one last time, and point readers there for per-case detail.